A data-journalism team has set up an agent to analyze public datasets, and their Python notebook already holds a `session` object. Before asking for real analysis, a reporter wants a trivial first task to confirm that the agent responds, but she doesn't know what shape the instruction takes.

Work in a Claude Managed Agents (beta) session begins with a user event, sent through `client.beta.sessions.events.send`:

```python
client.beta.sessions.events.send(
    session.id,
    events=[
        {
            "type": "user.message",
            "content": [
                {"type": "text", "text": "List the files in the working directory."}
            ],
        },
    ],
)
```

The session ID is the first argument, and `events` is a list. The event's `type` is `user.message`, and its `content` is a list holding a `text` block with the instruction. The agent's responses are read from the session event stream. On Amazon Bedrock, most session samples need changes, so its dedicated Managed Agents guide applies there.